The MyBills AI plugin checks Indian household bills in a Claude chat, but nothing is paid inside Claude. When a bill is due, the plugin's reply ends with a link. That link opens the bill on recip.to, and recip.to is where the user pays. Within the chat, the plugin shows the amount, the due date and the name on the bill.